Capability access is an option on the Capabilities tab of the custom role editor for Claude Enterprise plan organizations. It lets an admin grant capabilities in bulk when creating or editing a role, instead of toggling each one individually. Choosing "All capabilities" gives the role every capability, including those in beta and research preview. Choosing "All generally available" gives the role every generally available capability. Capabilities are features such as chat, Claude Cowork, Claude Code and web search, and a feature still has to be enabled at the organization level before a custom role can grant it.